**21,333: the non-streaming threshold by Claude SDK**

Five Claude SDKs refuse a non-streaming request whose `max_tokens` exceeds 21,333. Python raises `ValueError`, TypeScript raises `AnthropicError`, Ruby raises `ArgumentError`, and Rust gives an error. Go gives an error too, and spells the field `MaxTokens`. The Claude API itself has no such rule. The C#, Java and PHP SDKs and the CLI never refuse for the models listed in Claude models; their request runs until its timeout.